Personal accounts on claimed domains are due to be migrated or deactivated at a pending domain claim's deadline, but that no longer happens if the claim is cancelled before taking effect. The Claude Compliance API activity feed (`GET /v1/compliance/activities`) keeps a record of such a cancellation, naming the claim in `domain_claim_id` with a value like "dclm_01Ab...". The activity has the type `domain_claim_cancelled` and the object name `DomainClaimCancelled`.